**Q: A connector is listed in `.mcp.json`, so the privacy-legal plugin's integration check should give it a ✓, correct?**

No. The `cold-start-interview` skill in Anthropic's privacy-legal plugin (claude-for-legal) tells Claude to report ✓ only when an MCP (Model Context Protocol) tool call has actually succeeded. A connector that is configured but untested should instead be marked ⚪, along with a one-line how-to for confirming it. Reporting ✓ from `.mcp.json` declarations alone is explicitly forbidden, and the skill gives its reason: doing so "misleads users into thinking something is wired up when it isn't." Under this rule, ⚪ means a connector hasn't yet been proven by a real call.